**Can I list only the Agent Skills my team uploaded?**

*I'm building an admin page on the Claude API and thought the listing call would show just our own Skills. Will Anthropic's show up as well, and can I separate them?*

Both kinds come back. The List Skills endpoint of the Skills API returns Anthropic Skills, the pre-built ones such as `pptx` and `docx`, along with custom Skills, the ones uploaded to your workspace with generated IDs like `skill_01AbCdEfGhIjKlMnOpQrStUv`. To narrow the results, use the endpoint's `source` parameter, which filters by where a Skill comes from. For your admin page, filtering with `source` is how you keep your team's custom Skills apart from Anthropic's.